**Q: When were the Extended events scheduled relative to the main Code with Claude days?**

Anthropic placed each Extended event on the day after the Code with Claude event in the same city. Extended is the second event that Anthropic added to its Code with Claude developer series, just for independent developers and early-stage founders. It was scheduled for May 7 in San Francisco, May 20 in London and June 11 in Tokyo.

| City | Code with Claude | Extended |
|---|---|---|
| San Francisco | May 6 | May 7 |
| London | May 19 | May 20 |
| Tokyo | June 10 | June 11 |